**We're excited about Claude Tag and my manager wants to let it run on its own from day one. Is that the right way to start?**

The recommended habit is to extend trust a step at a time. Begin by giving both Claude and yourself ways to check the work. Then watch the results on a given kind of task. Once Claude Tag's results on that kind of task are reliably good, let it do more on its own, such as replying without being tagged or repeating tasks on a schedule. The judgment is made for one kind of task, so base the extra independence on checked results for that task.